Claude Sonnet 5.5 subagents, directed by a Claude Opus 5.5 orchestrator, were one way Anthropic handled work larger than one context window on its internal defect-search benchmark. The comparison was one Claude Opus 5.5 session per part at its default effort. Scores were about the same, and the subagent setup cost about a third less. In both arrangements the work is split into parts, with one session or one subagent assigned to each part.